While writing an on-call runbook for a parcel-locker support bot, an engineer needs to sort failures into categories. Some come from fetching one flagged chat, some from listing open matters, and one error matches nothing she has seen described.

Two points organize Safety Cases API troubleshooting on Claude Platform. First, "message read" has a specific meaning: a request to read a flagged message. Advice about a message read returning 400, 401, 403, 404 or 503 applies to that request, while a failure to list Safety Cases is a separate symptom with its own remedy. Her runbook should record which kind of request failed and what the API returned. Second, for an error that the Safety Cases API troubleshooting guide doesn't list, she turns to the guidance on handling Compliance API errors, which covers those cases.